Rafael builds software for a chain of bicycle repair shops. He needs code that creates a work order, updates it as parts arrive, saves the changes, and runs extra logic around the moment of saving. His application uses DevExpress XAF (eXpressApp Framework).

The skill for this in the Dx Xaf plugin, listed in the Claude marketplace, is `devexpress-xaf-business-logic`. It implements XAF CRUD operations (create, read, update, delete) and business logic with `IObjectSpace`. According to its description, it is used when creating, reading, updating, or deleting objects, when calling `CommitChanges`, and when handling ObjectSpace events such as `Committing` and `Committed`.

Each part of Rafael's job is on that list: creating and updating the work order are CRUD operations, the save involves `CommitChanges`, and the extra logic is where the `Committing` and `Committed` events come in.